**Having Claude guided through a plugin or MCP server build**

A developer working in Claude Code can build a Claude plugin or an MCP server together with Claude, while skills written for that purpose lead Claude through the process. Anthropic publishes those skills as Claude Code plugins in its GitHub repository `anthropics/claude-plugins-official`. The two plugins to look for there are named `plugin-dev` and `mcp-server-dev`.